Duplicate files often collect in a design system's uploads folder, so that folder is a convenient first target when the design system as a whole exceeds what can move from standalone Claude Design to Claude. Delete unneeded files, then run the check again. In this situation the check card names no individual files and reads only "It's too large. Make it smaller."